Noor handles second-line support for a scheduling app. An engineer pasted three long identifiers into a ticket without labels and asked her to retire the finished agent thread. She has to work out which string goes where.

The beginnings of the strings tell her. In Anthropic's example response for Archive Session Thread, a Claude API endpoint in the Managed Agents beta, each ID starts with a prefix for its type:

```json
{
  "id": "sthr_011CZkZVWa6oJjw1rgXZpnBt",
  "session_id": "sesn_011CZkZAtmR3yMPDzynEDxu7",
  "agent": {
    "id": "agent_011CZkYqphY8vELVzwCUpqiQ"
  }
}
```

In this excerpt, `sthr_` marks the session thread, `sesn_` marks the session that it belongs to, and `agent_` marks the agent. For `POST /v1/sessions/{session_id}/threads/{thread_id}/archive`, Noor puts the `sesn_` value in the first slot and the `sthr_` value in the second. The agent ID is not part of the path.